`web_search` searches the web for information, and its companion `web_fetch` retrieves content from a URL. These are the two web tools in the built-in toolset of Claude Managed Agents (beta), `agent_toolset_20260401`. Amazon Bedrock offers neither of them. An agent on Bedrock can still perform web searches by using AWS's Web Search Tool, which it reaches through Amazon Bedrock AgentCore Gateway.